**Do I have to write my own pagination loop for an admin view of our Claude batches?**

*I'm building a small internal dashboard in Java that shows our Message Batches. With other APIs I've had to track cursors by hand, and I'd rather not do that again.*

No manual loop is needed. The Claude Java SDK lists Message Batches with `client.messages().batches().list()`, and calling `.autoPager()` on that result iterates over the batches across pages for you. This one line prints each batch ID:

```java
client.messages().batches().list().autoPager().forEach(b -> System.out.println(b.id()));
```

For your dashboard, replace the `println` with whatever collects the rows. An ID obtained this way can be passed to `client.messages().batches().retrieve(...)` or `client.messages().batches().cancel(...)`, both of which take a batch ID.